**Q: I write economic briefings for a living. What kinds of output can I expect to produce in Claude with the Oxford Economics connector?**

The Claude marketplace listing for the Oxford Economics MCP connector names seven kinds: concise explanations, summaries, report-backed analysis, assumptions, risks, conclusions, and data tables, all generated from Oxford Economics sources. For briefing work, that range runs from a short explanation or summary, through the assumptions and risks behind a view, to a table of figures. The connector supplies this material through two tools. EconomicAnalysis gives narrative answers grounded in Oxford Economics reports and research, and EconomicData returns numerical data and forecasts. This list of uses is the listing's own description of the connector.